You don't have to tell a Claude Managed Agents agent where its cross-session documents are mounted. Say a session has two memory stores attached (memory stores are in beta), one with user preferences and one with project conventions. Each store becomes a directory in the sandbox, and the platform describes each of those mounts in a note that it adds to the system prompt on its own. Mounted directories don't apply on Amazon Bedrock, where memory tools run by the service provide access.